Analytics chat on Claude's Enterprise plan treats the chart as the answer. The chart renders inline, and Claude's summary below it calls out the direction and magnitude of change, for example "spend dropped roughly 40% starting March 12." Claude won't judge whether a number is good or bad for your organization. You can, however, ask it to compare the number against a prior period.